At a soil-testing lab, data scientists mostly work in notebooks while the web team edits application files. The notebook group says that it turns down Claude Code's changes more often than the web team does, but nobody has numbers.

The Claude Code Analytics API has tool usage metrics for this. It reports acceptance and rejection rates for different Claude Code tools, broken down by tool type: Edit, MultiEdit, Write and NotebookEdit. The lab can set NotebookEdit's figures beside those for Edit, MultiEdit and Write, and see whether the complaint holds.

To collect the data, someone with Admin API credentials, such as a Console Admin API key, calls `/v1/organizations/usage_report/claude_code` on the Claude API with a `starting_at` date. Each request covers a single day, so a comparison over several weeks means repeating the call for every date.